`computer_toolset_20260801` is the tool type that turns on the computer use tool in the Claude API. Placing it as an entry in the `tools` array of a Messages API request gives Claude screenshot, mouse and keyboard member tools, which the developer's application then executes in its own environment. The entry consists of a `type` field alone, and a request using this toolset version requires no beta header.

```json
{"type": "computer_toolset_20260801"}
```